A QA engineer runs Claude Desktop on lab machines that are deliberately starved of memory and disk. She does not want the resulting failures sent to Anthropic as though real users had hit them.

The key she needs is `disableEssentialTelemetry`, called "Block essential telemetry" in the app. It belongs to the managed configuration of Claude Desktop on 3P (third-party deployments), is a boolean with a default of `false`, and has been available since version 1.2581.0. Setting it to `true` blocks crash, error and performance reports to Anthropic. With it on, the app only logs crashes.

Its reach is wider than crash reporting. The same key also stops the app's product-usage analytics and Claude Code's error reports, so both of those go quiet on the lab machines too.